Halfway through the month, the owner of a small plant nursery notices that her Pinterest advertising money seems to be going out faster than she planned. She would like to see a few options with a firm upper limit, and she wants nothing about her spending changed while she thinks them over.

The pinterest-ads-budget-pacing skill matches both wishes. Part of the Pinterest Ads Optimizer - Automations.app plugin in the Claude marketplace, it reviews Pinterest Ads budget pacing, which is the rate at which a budget is used, and proposes capped budget scenarios without changing spend. All 12 skills in the plugin are read-only.

After clicking "Add to Claude" on the plugin's listing, she can use pinterest-ads-budget-pacing for the review. The scenarios it produces are proposals, and her spend stays as it was.